**Casual question:** My agent paused at its spend limit and I just wanted a quick summary of where it got to, so I sent one tiny `user.message`. Rejected! Even a small one?

**Answer:** Size doesn't matter here. While a Claude Managed Agents session is at or over its session budget (beta), any event that would start new work, `user.message` included, gets a 400 error. The error message names the settle events the session still accepts, which finish work already in progress:

- `user.tool_confirmation`
- `user.tool_result`
- `user.custom_tool_result`
- `user.interrupt`

None of those triggers a new model request. To get your summary, first change the budget to a value above the consumed list cost, or remove it (permanent for that session). The paused work resumes automatically.